Interleaved thinking names a specific moment of reasoning on Claude Platform: the one that follows a tool's return. At that point a supported model, for example Claude Sonnet 5.6, can consider the result and only then make its next tool call or give its answer. A turn without interleaved thinking has no such moment, because the model thinks once, when the turn begins.